**What users notice decides the latency target**

On a call with a Claude-powered voice agent, the long silences are what stand out. A person who is waiting for a completed result feels something else, namely how long the job usually takes. The Claude Cookbook uses this contrast to settle cases where an optimization shifts slow tasks and typical tasks by different amounts: the measure that users feel more comes first. Rarer stalls get separate treatment, a cap on the longest task. The caller's concern corresponds to p90, the time that 90% of tasks finish within, and the waiting person's to p50, the median.